The four-step test for kept thinking confirms that thinking blocks survive Claude API compaction (beta). First, run a brief conversation with thinking on, using one model that runs the prefix check, such as Claude Fable 5.1, throughout. Second, compact the older turns, leaving out at least one turn that holds a thinking block. Third, send the compaction block, the kept turn and a new `user` message in that order, with `thinking.block_binding.prefix_mismatch_behavior` set to `"error"`. Fourth, read the result. The headers are `compact-2026-09-04` and `thinking-binding-controls-2026-08-01`.